**Every time I tweak a skill I quit Claude Code and start over so it picks up the edit. It's getting tedious. Is the restart really required?**

You can stop restarting. Claude Code 2.1.0, released January 7, 2026, added automatic skill hot-reload. With it, skills became available immediately, without restarting the session, when they were created or modified in either of these directories:

```
~/.claude/skills
.claude/skills
```

The feature covered brand-new skills as well as edits to existing ones, so you can write a skill and then revise it within one session. If a change doesn't appear, confirm that the skill lives in one of those two directories and that `claude --version` reports 2.1.0 or later.